Building a feature over several commits in Claude Code can follow a set order: `/commit` after each round of changes, then `/commit-push-pr` once the pull request (PR) is ready to be opened. After several PRs have been merged, a maintenance step clears out stale local branches:

```bash
# After several PRs are merged
/clean_gone
# Clean workspace ready for next feature
```

These are the feature branch and maintenance workflows given in the README of Anthropic's Commit Commands Plugin.